Facts about a file and the file itself come from separate calls in the Claude Files API. A TypeScript program that wants to see how big something is before fetching it can read the description first and the content second. The description, with `filename` and `size_bytes`, comes from `client.files.retrieveMetadata`; the actual content comes from `client.files.download`. Use SDK 0.119.0 or later and leave out any beta header. Amazon Bedrock and Google Vertex AI don't support this API.

```typescript
import Anthropic from "@anthropic-ai/sdk";

const client = new Anthropic();
const fileId = "file_011CNha8iCJcU1wXNR6q4V8w";
const meta = await client.files.retrieveMetadata(fileId);
console.log(`Fetching ${meta.filename}, ${meta.size_bytes} bytes`);
const response = await client.files.download(fileId);
const content = Buffer.from(await response.arrayBuffer());
```